**Adding a marketplace and a plugin from the shell in one line**

A setup script may need a Claude Code plugin from a marketplace, that is, a plugin catalog, that the machine hasn't registered yet. No session has to be opened for this. On Claude Code v2.1.292 and newer, a single shell command registers the marketplace, skipping any confirmation for that addition, and goes on to install the plugin. Pass the plugin name and the marketplace source to `claude plugin install` using `--marketplace`:

```bash
claude plugin install deploy-helper --marketplace your-org/plugins
```